**`sed -i` in Claude Code**

`sed -i`, the shell command that edits a file in place, changed handling in Claude Code 2.1.309 (October 22, 2026). Earlier versions showed a simulated file-edit preview for it. From that release, the command got the standard Bash permission prompt and ran exactly as written. The change had a side effect: a `sed -i` edit came to be treated like other Bash edits, so `/rewind` no longer restores it.